**Permissions and attribution for personal connectors in Claude Tag**

Personal connectors are tools a member adds to their own claude.ai account, like a calendar or email. When Claude Tag (Claude in Slack) uses them for a member's task in a channel, the work runs with that member's permissions, so Claude reaches only what the member's account can reach. The work is also recorded under the member's name. Routines and other work Claude starts on its own in a channel are different: they use the channel's own access and never a member's connectors.